# Delegation behavior in Claude Fable 5.2

A subagent is a model session that the main agent starts through a tool to handle part of a task. Claude Fable 5.2 has no fixed appetite for subagents: the harness (the code and prompts around the model) and the tasks determine how much it delegates. Given short tasks and a minimal subagent tool, it seldom started one in Anthropic's testing. Inside an agentic coding product whose prompts encourage delegation, it handed work off readily.

Effort, the setting that governs how much the model thinks, matters too. At higher levels such as `xhigh` and `max`, Anthropic observed Claude Fable 5.2 in an agentic coding product starting subagents to review its own work. Claude Fable 5.1 did not do so on the same tasks.

Delegation has benefits and a price. Work that parallelizes well can finish sooner, and early testers reported good results when Claude Fable 5.2 planned and orchestrated for other models. Subagents can also make up a large part of a session's cost, which is why developers should find out which model their subagents run on by default.

The subagent tool's description is one control, and it should be rewritten only when Claude Fable 5.2 starts more subagents than the tasks call for. A rewrite pays off most where the harness already invites delegation and subagents consume a large share of tokens. When the description is plain and no other prompt asks for delegation, a new one is probably unnecessary. Any lines in the system prompt, skills, or agent files that tell the model to delegate should be examined before the description is touched.